**Am I right that `config()` has to come before any other Zoom Apps SDK call?**

Yes. The Zoom plugin's zoom-apps-sdk skill (anthropics/knowledge-work-plugins) says `config()` "gates everything." It must be called first and must list every capability the app uses, because unlisted capabilities throw errors. Check `unsupportedApis` for compatibility with the Zoom client version. The call also throws outside Zoom, since the SDK only works inside the Zoom client. For that case the skill advises always wrapping it in try/catch with a browser fallback:

```javascript
try { await zoomSdk.config({...}); } catch { showBrowserPreview(); }
```